**Q: Python SDK: how do I check whether a customer got approved for Enterprise Frontier Safeguards?**

Retrieve their user profile and look at `programs.efs`, which holds the Enterprise Frontier Safeguards (EFS) state. The endpoint is `GET /v1/user_profiles/{id}`. With the Anthropic Python SDK, where `profile_id` is the customer's user profile ID:

```python
client = anthropic.Anthropic()

profile = client.user_profiles.retrieve(profile_id)

print(profile.programs)
```

Then act on `programs.efs.status`, which is `pending`, `active` or `rejected`. If `programs.efs` is `null`, the customer has no EFS status. That empty value appears as `None` in Python and Rust, `nil` in Ruby and `Optional.empty()` in Java. In C# and Go, the field is named `Programs.Efs`.